A proxy address that carries a user name and password in the `user:pass@` form will not be accepted by Claude Desktop on 3P, and neither will the address of a SOCKS proxy. An administrator who routes the app and the agent through a proxy has to supply an HTTP proxy URL without embedded credentials. Both rejections apply to the managed-configuration key `egressProxyUrl`, labeled Proxy server URL in the app.